**Q: My advisor tool request has `claude-sonnet-5-6` as the main model and `claude-opus-4-8` as the advisor, and I get a 400. Isn't an Opus always able to advise a Sonnet?**

Not in every case. In the Claude API's advisor tool (beta), the main model is called the executor, and each executor has its own accepted advisors. Claude Sonnet 5.6, the best combination of speed and intelligence, takes ten:

- Claude Mythos 5.2, 5.1 and 5
- Claude Fable 5.2, 5.1 and 5
- Claude Opus 5.6, 5.5 and 5
- Claude Sonnet 5.6 itself

Claude Opus 4.8, Opus 4.7 and Sonnet 5.5 are all off that list, which explains your `400 invalid_request_error`. Change the `model` in the tool definition to a listed model such as `claude-opus-5-6`.